**Choosing which memory store receives a new memory on Amazon Bedrock**

A request that creates a memory (a text document at a path inside a memory store) has to say which store the document belongs in. On Amazon Bedrock, the beta Create a Memory endpoint of the Claude API reads that from the URL, not from the request body. The store's ID, a string that looks like `memstore_...`, sits between `memory_stores/` and `/memories`:

```
/anthropic/v1/memory_stores/{memory_store_id}/memories
```

That part of the URL is the path parameter named `memory_store_id`.